**How to split a Ruby Message Batch job into a submit step and a collect step**

A Message Batch in the Claude API is a group of message requests submitted together and collected later. Processing can take up to 24 hours, so it makes sense to write the job as two scripts joined by the batch ID. In both scripts, `client` is a Claude Ruby SDK client.

*Step 1: submit.* Call `client.messages.batches.create` with a `requests:` array. Every element is a hash holding a `custom_id`, which is your label for the request, and `params`, which holds ordinary message parameters.

```ruby
batch = client.messages.batches.create(
  requests: [{
    custom_id: "request-1",
    params: {
      model: :"claude-opus-5-6",
      max_tokens: 16000,
      messages: [{ role: "user", content: "Summarize climate change impacts" }]
    }
  }]
)
File.write("batch_id.txt", batch.id)
```

*Step 2: keep the ID.* The last line saves `batch.id` outside the process. The collecting script needs that value both to check status and to fetch output.

*Step 3: wait.* The second script loads the ID and retrieves the batch once a minute until `processing_status` equals the Symbol `:ended`.

```ruby
batch_id = File.read("batch_id.txt")
sleep 60 until client.messages.batches.retrieve(batch_id).processing_status == :ended
```

*Step 4: read.* Fetch the output with `results_streaming` and iterate over it. Ruby has no `batches.results` method, so `results_streaming` is the name to use.

```ruby
client.messages.batches.results_streaming(batch_id).each do |entry|
  puts "[#{entry.custom_id}] #{entry.result.type}"
end
```

The loop prints one line per entry, pairing the label from step 1 with the type of its result.